An immigration clinic that needs a timeline built from client documents, and a transactional clinic that handles NDA triage or vendor review, each get a suggested outside skill when the supervising attorney runs `build-guide` in the legal-clinic plugin (anthropics/claude-for-legal). Both come wrapped in supervision. The timeline is flagged for the supervisor before it feeds a filing, and the skill proposed for it is `litigation-legal:chronology`. The transactional review is run by the student and flagged for the supervisor before it reaches the client, and the skill proposed for it is `commercial-legal:review`.